From a terminal on his laptop, an administrator at a ferry-scheduling company needs to halt the timetable agent with `curl`. He can sign in, but he needs the credential as text that he can put in a request header.

The terminal login command of a self-hosted Claude Managed Agents server provides it. With the `-print-env` flag added, the command prints a single sign-on token. It accepts either of two addresses: the server's `https://` address, or a port forward to `127.0.0.1`.

He then unsets `ANTHROPIC_API_KEY`, sets `ANTHROPIC_AUTH_TOKEN` to the printed token, and sends it as `Authorization: Bearer $ANTHROPIC_AUTH_TOKEN`. For a pause, the token has to be an administrator's or the agent creator's.